**Q: After every `messages.create()` call I run my own validator over Claude's JSON. It feels like boilerplate. Can the SDK do that step?**

It can. The recommended way to get structured JSON from the Claude API is `client.messages.parse()`, which validates the response against your schema automatically.

If you'd rather stay on `messages.create()`, that remains valid. Pass the schema through the `output_config` parameter:

```
output_config: {format: {...}}
```

Here `{...}` stands for your format definition. This enables JSON outputs, the structured-outputs feature that holds Claude's response to a schema, while the automatic validation step belongs to `parse()`. In the Python and TypeScript SDKs, be ready for `messages.parse()` to raise an error when the JSON is cut short, and for `parsed_output` to be null when `content` is empty.